**Truncation at 64 and 500 characters in plugin uploads**

A plugin uploaded through the Plugins API for Claude Enterprise can end up with a display name that stops at 64 characters or a description that stops at 500. Such cuts occur when the values come from the frontmatter of a top-level `SKILL.md` that declares plugin components under a manifest key, for example `mcpServers`, and so adds to the manifest. The server keeps the first 500 characters of a `description` taken from there. It keeps the first 64 characters of the frontmatter `name` and stores them as the manifest's `displayName`.